When two parts of a repository follow different conventions, say `frontend/` and `api/`, Claude Code lets each part carry its own rules. Those rules arrive only once Claude reads files in the folder concerned, so they are absent when the session first opens. The mechanism is a subdirectory-level markdown file, `<subdir>/CLAUDE.md`, for example a `CLAUDE.md` inside `frontend/` and another inside `api/`.